**Interview guide: five questions on Claude Managed Agents streaming, with what to listen for**

These prompts test a candidate's grasp of the session event stream in Claude Managed Agents (beta), using the Python SDK.

**1. You must send a `user.message` and read the reply. Which call comes first?** A strong answer opens `client.beta.sessions.events.stream(session.id)` in a `with` block and calls `client.beta.sessions.events.send(session.id, events=[...])` inside it. Listen for the reason: streams deliver only events emitted after opening, so sending first is a race condition.

**2. When does response text reach the client?** By default it comes in buffered `agent.message` events, and each waits until its model request has completed. The candidate should name previewing responses with event deltas as the way to render text mid-generation.

**3. Explain these lines from a reconnect loop.**

```python
for event in stream:
    if event.type == "event_start" or event.type == "event_delta":
        continue
    if event.id in seen_event_ids:
        continue
```

Delta previews aren't enabled on that connection, and the loop steps past `event_start` and `event_delta` events first. Only the remaining events have `event.id` compared with `seen_event_ids`, the set of IDs already seen.

**4. How do you add system-level context to a session?** The application sends a `system.message` event, which appends it. A good candidate separates this from the `user.*` events, whose job is starting and steering the session.

**5. Can a webhook handler reuse the stream's type strings?** Not safely. Webhook event types form their own set, and some names differ. The idle event is `session.status_idle` on the stream and `session.status_idled` in webhooks.